**`xhigh`, `high`, `medium` and `low` on Claude Opus 5**

These four values are levels of the effort parameter, which sets how much Claude Opus 5 thinks:

- `high` is the default and the place to start.
- `xhigh` is the step up for demanding coding and agentic work.
- `medium` and `low` deliver strong quality at a fraction of the tokens and latency of higher settings.

Which level a given workload uses should come from the developer's own evals, meaning tests run on the application's real tasks, with adjustments made up or down from `high`.